A market analyst stopped one helper that had wandered off topic, or so she thought, and found that all the helpers had paused. The developer who supports her reads the history of that multiagent Managed Agents session on Amazon Bedrock.

The beta List Events endpoint shows a `user.interrupt` event, which pauses agent execution and returns control to the user. Its reach depends on the optional `session_thread_id` field. Without that field, the event interrupts every non-archived thread in a multiagent session, or the primary thread alone in a single-agent session. With it, only the named thread is interrupted. The analyst's event had no thread id. A targeted interrupt appears like this:

```json
{
  "type": "user.interrupt",
  "id": "sevt_01AbCdEfGhJkMnPqRsTuVwXy",
  "sent_by": null,
  "session_thread_id": "sthr_01ZyXwVuTsRqPnMkJhGfEdCb"
}
```